# How to Start a wage-hour-qa Session

The wage-hour-qa skill in the employment-legal plugin (repository anthropics/claude-for-legal) takes a single argument, the question itself:

```
/wage-hour-qa [question]
```

It is intended for any employment law question, and for phrasings such as "what's the rule in [state]", "is this exempt", "do we have to pay overtime for" and "can we classify this as".

**What happens on invocation.** The skill directs Claude to load the jurisdictional footprint, meaning the states and countries where the organization has employees, from this file:

```
~/.claude/plugins/config/claude-for-legal/employment-legal/CLAUDE.md
```

Claude is then to work out which jurisdiction the question concerns, answer under that jurisdiction's rule with citations, and flag the answer if it is a close call or the law is shifting.

**Matter workspaces.** Claude is also told to look at `## Matter workspaces` in the practice-level CLAUDE.md. In-house users have `Enabled` set to `✗` by default, and in that case practice-level context applies and the matter machinery stays out of sight.

If workspaces are enabled and no matter is active, expect Claude to ask which matter the question belongs to. There are two ways to reply: say `practice-level`, or run the switch command.

```
/employment-legal:matter-workspace switch <slug>
```

With a matter active, Claude is to load that matter's `matter.md` for context and overrides and to write outputs to the matter folder:

```
~/.claude/plugins/config/claude-for-legal/employment-legal/matters/<matter-slug>/
```

Files belonging to a different matter are off limits unless `Cross-matter context` is `on`.